Bench, computational and clinical researchers in the life sciences who have never used an AI tool can still start learning with Claude, because one Claude Academy course needs no AI background. Its format is short and practical: a lesson lasts between 2 and 7 minutes, and the majority are exercises done directly in Claude. That course is AI Fluency for Scientists (beta).